**I signed up for Claude Console on my own last month and want to script usage reports. Why can't I create the admin key the reports ask for?**

An individual Claude Console account can't create an Admin API key. You first need an organization, which you set up in the Console on the Organization settings page at `platform.claude.com/settings/organization`.

This matters for your script because the legacy Usage and Cost API is part of the Admin API and requires Admin API credentials. If the work is for an employer, ask whether the company already has a Claude Console organization. A company that has one can use the Admin API with that organization.